A component that fails to render is investigated by logging two values, its props and its current state, each under a bracketed component label such as `[ComponentName]`. State that fails to update calls for three checks instead: new objects versus mutation of existing ones, the dependencies given to `useEffect`, and state setters that may be missing. This advice is addressed to an autonomous coding agent and comes from the frontend part of Step 3, "Debugging by Problem Type", in `prompts/DEBUGGING_GUIDE.md` of the archived repository anthropics/riv2025-long-horizon-coding-agent-demo.